`anthropic-workspace-id` is sent on all calls of a C# Claude API client when it appears in the `ExtraHeaders` dictionary of a `ClientOptions` object. That object is the argument to the `AnthropicClient` constructor, and the file includes `using Anthropic.Core;`. In the Anthropic C# SDK, the dictionary is a `Dictionary<string, string>` that maps header names to values, and `wrkspc_...` stands in for the real workspace id.

```csharp
using System.Collections.Generic;
using Anthropic;
using Anthropic.Core;

AnthropicClient client = new(new ClientOptions
{
    ExtraHeaders = new Dictionary<string, string> { ["anthropic-workspace-id"] = "wrkspc_..." },
});
```